A renewals manager hasn't heard from her strongest supporter at a customer in weeks. She suspects he has moved on, and she also wants to know who recently joined.

Common Room's account-research skill checks both directions. For arrivals, Claude flags any contact whose `jobChangeDate` is recent as a new arrival. Departures need another step, because the skill's Contact query returns only current employees and someone who left simply isn't in it.

The check uses `topContacts`, an Organization property of up to 5 names and titles that can still include people who have left. For any `topContacts` entry the Contact query didn't return, Claude fetches `currentCompany`. Anyone now at another company has left and gets flagged, especially a former champion, which is the case the renewals manager is worried about.